**Q: I set the issuer on our gateway to `https://identity.anthropic.com`. That's Anthropic's identity host, so why are all the Claude Tag tokens refused?**

The bare host isn't the issuer. A gateway that verifies Claude Tag federated agent access tokens must use this exact value, path included:

```
https://identity.anthropic.com/agents
```

Any other value rejects every token. That covers the bare host you entered, a different path, and the correct address with a trailing slash added. The token that the console's connection check sends is rejected the same way, so a wrong issuer fails that check as well as Claude's real requests. Add `/agents` to your setting and leave nothing after it.